An operations coordinator at a recruiting firm needs a script that sets up interview calls and collects links that candidates open in a browser. Nothing has to appear inside the firm's own app.

For this, the `zoom-general` skill of the partner-built Zoom plugin for Claude chooses `zoom-rest-api`. Its SDK vs REST matrix assigns getting browser join links and managing meeting resources to the REST path and says not to route them to a Meeting SDK join implementation. The REST path has its own boundary as well. The skill confines it to resource management, reporting or link distribution, unless the user explicitly requests a mixed architecture. Creating interviews and handing out their links sits within that boundary. If the firm later wanted meetings embedded in its app, the skill would point to `zoom-meeting-sdk` for that part.